**Token fields in Claude for Government Analytics API usage rows**

The `usage` object in a `/usage` row from the Claude for Government Analytics API (beta) splits tokens by kind. `uncached_input_tokens` counts input neither read from nor written to the prompt cache. `cache_creation` counts input written to the prompt cache, divided into 5-minute and 1-hour writes. `cache_read_input_tokens` counts input read from the prompt cache, and `output_tokens` counts what Claude generated. `total_tokens` is input and output together, with cache writes and cache reads included. A shortened example:

```json
"usage": {
  "uncached_input_tokens": 297877,
  "cache_creation": {
    "ephemeral_1h_input_tokens": 0,
    "ephemeral_5m_input_tokens": 458327
  },
  "cache_read_input_tokens": 5718706,
  "output_tokens": 166493,
  "total_tokens": 6641403
}
```